**Demand Intake, Demand Letter Drafter and Demand Received Triage**

Demand Intake, Demand Letter Drafter and Demand Received Triage are the three demand-letter agents in the `litigation-legal` plugin of Anthropic's Claude for Legal. Demand Intake gathers pre-drafting context on parties, facts, basis, leverage and privilege. Demand Letter Drafter drafts a demand with FRE 408 (Federal Rule of Evidence 408) awareness and a send gate. Demand Received Triage triages an inbound demand with options, a portfolio cross-check and a handoff. Their commands follow the same order:

```
/litigation-legal:demand-intake
/litigation-legal:demand-draft
/litigation-legal:demand-received
```